**How much TypeScript will the `MessageParam` change break?**

We're planning the jump to `@anthropic-ai/sdk` v1. What should I expect from the new message types, especially system messages?

**Answer:** Most code needs no edit, because only the types changed. `MessageParam` became a union of user, assistant, and system types, and a literal like `{ role: "user", content: "Hello, Claude" }` passes the compiler as it did.

The system type is the different one. Its `content` accepts a string or text blocks, and in `beta` also `tool_addition` and `tool_removal` blocks, so an image block there won't compile anymore. In `beta`, `clear_at` and `output_config` exist on the system type alone, and its `content` is optional. As a result, the `content` of a `BetaMessageParam` may be `undefined`.